A blind software tester uses a screen reader in VS Code. After asking Claude a question, she wants to jump straight to the answer, and when she approves an action permanently she wants to choose where that approval is stored without a mouse.

Claude Code 2.1.268 added two features to its VS Code extension for keyboard and screen reader users. The command "Claude Code: Focus last message" moves keyboard focus to the newest message in the conversation, so she can reach the latest reply directly.

The second concerns always-allow permission rules, which let an action run without asking again. The Left and Right arrow keys change where such a rule is saved. She presses them to pick the location before confirming the rule.